Owner-only controls in Claude Tag stay with an Owner even on Enterprise, where other administration can be delegated. They are the switch at the top of the Claude Tag page that turns Claude Tag on or off for the whole organization, `Allow direct messages`, `Who can tag Claude`, pairing or disconnecting Slack workspaces, channel name rules and the bundles on them, `Channels Claude can search`, and choosing `Full access` or `Inherit` for channels with guests.